A `type: cloud` environment in Claude Managed Agents defines the cloud sandbox where an agent runs, and every session that references it receives its own fresh Linux container. The release status of these cloud sandboxes is beta, and it does not vary by model. Whether an agent uses `claude-opus-5-6`, `claude-sonnet-5-6`, `claude-haiku-5-5` or any other supported Claude model, its cloud sandbox is in beta.